Claude Motion is Anthropic's beta feature, announced October 8, 2026, for making animated explainers. It animates a user's text, charts, shapes, and images. The method is writing code: Claude produces code that performs the animation, and no video generation model is called to create it.